A Claude Code session sends its full history with each turn, and if nothing were reused, the API would have to reprocess all of it every time. The feature that avoids this repeated work is prompt caching. Previously processed content is picked up again and charged at the cached token rate, leaving full processing for new or changed material only, which improves both speed and cost-efficiency.